**Preparing your history before starting a thread over**

Resending a stored history as it is can exceed the four `cache_control` breakpoints allowed with `thread` on the Claude API (message threads, beta). Clear the markers from older messages, leaving one on the final block if you mark messages by hand, and drop a response that stopped with `schema_enforcement_failed`. Send the result with `system` and `tools` in a create request. This procedure is the replay that answers `thread_not_found`. Later turns use its response, here `replay` in Python:

```python
next_turn = client.beta.messages.create(
    model="claude-opus-5-6",
    max_tokens=1024,
    messages=[{"role": "user", "content": "What is the next step?"}],
    thread={"type": "continue", "previous_message_id": replay.id},
    betas=["message-threads-2026-08-12"],
)
```